**Questions a finance team asks about Claude Enterprise spend limit numbers**

These answers concern the Spend Limits API, which Claude Enterprise organizations use to manage per-member spend limits. Claude Platform (Claude Console) organizations cannot use it.

*When does a member's spend start over?* At 00:00 UTC on the first day of every calendar month. The `period` field names the recurring window in which a limit is enforced and after which spend resets, and `monthly` is the only supported value. Code should still accept other values, because `period` is an open set. A limit's identity is the combination `(scope, period)`.

*Is `"50000"` fifty thousand dollars?* No, it is $500.00 USD. Every monetary value arrives as a string in the minor unit of the organization's billing currency, which is cents for USD. Read it as a decimal and divide by 100 to show dollars. Binary floating-point should be avoided for large values.

*Why does one member have no amount?* That depends on where the `null` came from. An effective row gives the limit that actually applies to a member, and there a `null` `amount` means unlimited, while `"0"` confines the member to the usage included in their plan. A configured row fetched with `GET /v1/organizations/spend_limits/{id}` says less: `null` there shows only that no number is set. The member's effective row settles whether they are unlimited or held to included usage.

*Can we reconcile our books against `period_to_date_spend`?* Treat it as informational rather than transactional. It holds what the member has spent since the current period began, in minor units that can carry a fraction, such as `"41280.125"`. When the spend reading is temporarily unavailable, it might show `"0"`.